Rating a small business's growth measures as green, yellow or red requires cutoffs. One set of starting values covers channel trend, funnel conversion, campaign return, product performance and customer sentiment, and is meant as a default for small and medium-sized businesses that gets adjusted to what the owner is really aiming for. These values appear in `thresholds.md`, a reference file of the growth-pulse skill in Anthropic's small-business plugin (repository anthropics/knowledge-work-plugins).